**Copying whole files into the chat**

Priya, a backend developer, has a bug in token validation. Her habit in Claude Code is to open `auth.ts`, copy all of it into her prompt and then ask her question. By afternoon her sessions feel heavy, and her usage drains faster than she expects.

The pasting is working against her. Whatever is pasted into a Claude Code prompt stays in context, the text sent to the model on each turn, in full and for the rest of the session. Naming the file by its path works better, because Claude opens the file itself, reads selectively and concentrates on the part she cares about. Her prompt becomes:

```text
look at the validateToken function in src/auth.ts
```

She types the path bare. Putting @ in front of it would inject the entire file plus its `CLAUDE.md` tree into context.